Past transcripts of an agent can be consolidated in a batch so that they become structured recall, according to the description of a Code with Claude workshop on agent memory. That workshop, "Agents that remember", aims to leave participants with an agent that remembers across sessions. The name its description gives for what participants use to perform the batch consolidation is Dreaming.